**Commands in a Claude Code plugin**

A command is a single Markdown file in a Claude Code plugin that the user runs by name, such as `/my-plugin:about`. Commands are the older format, and skills supersede them for new work. A skill, which is a `SKILL.md` file in its own directory, runs by name in the same way and can also carry supporting files in that directory. The plugin's `commands/` folder is best kept for files being moved over from `.claude/commands/`.